An enterprise account executive wants her pitch to a large insurer to speak to what its leadership is trying to achieve, and she also needs to know which vendors are already serving those goals. Draup for Sales, Draup's account intelligence plugin in the Claude marketplace, reports an account's strategic priorities. Draup's listing describes these as board-level priorities, and each one comes with the incumbents and the technology tied to it. An incumbent here is a vendor already in place at the account. When she asks about the insurer, the answer, grounded in Draup's proprietary data, pairs each priority with the suppliers and technology connected to it, which shows her both the goal and who she would be competing against.